Two decisions, which risks matter and when to escalate, remain with people under Anthropic's operating model for investment firms. Around those decisions sits routine work that Anthropic assigns to Claude: scenarios, breach notes and the daily commentary. The middle-office seat divided this way is risk management, as described in Anthropic's guide "The AI investment firm".